**Which file should the reported score come from?**

*Manifest summary or per-case file for the final hill-climb number? Claude app, fixed eval.*

Use the per-case file. Recompute the headline number yourself from the per-instance values in `results.jsonl`, and report that. An aggregate field in a manifest isn't trustworthy on its own, since a mixup such as mean versus sum can sit inside it unnoticed and produce a spectacular result that isn't real. The recomputation should be a standing step, done as a matter of routine and not only when a number happens to look suspicious. It is one of the checks that must pass before round 1 of `/claude-api hillclimb`, the workflow for iteratively improving a Claude-powered app against a fixed eval.